An application that runs its own Model Context Protocol (MCP) client gets tools, prompt messages and resources as MCP types, which have to be converted before they are used with the Claude API. That translation does not need to be written by hand. When a language's MCP SDK is used alongside the Anthropic SDK, the conversion is done by the Anthropic SDK's client-side MCP helpers, available in Python, TypeScript, C#, Go, Java, PHP and Ruby.